Gardeners photograph sick plants and upload the pictures, sometimes with a seed catalog attached, to a diagnosis app on the Claude API. The upload handler forwards each file untouched, and the answers often fill the whole phone screen.

Two items in a code-based cost profile cover this app. The media check asks whether images, PDFs or large files enter the context at full size. The output check asks how long the visible responses are and what `max_tokens` is set to in the request. The developer traces the path from upload to API call, notes that photos and catalogs arrive unreduced, samples some replies for length, and writes down the `max_tokens` value.

These findings show whether input-token hygiene and output-token hygiene are worth pursuing. Both count as free wins, applied ahead of tradeoffs such as a lower `effort` or a different model.